Devon manages a catering company and has just connected Xero, Stripe and Gmail. More unpaid invoices are now visible than before, and he is nervous that emails could start reaching customers while he is busy at an event.

The invoice-chase skill in Anthropic's Small Business plugin keeps its approval gate the same when more sources are added. Its reference file on additional accounts-receivable sources, `v2_sources.md`, opens with "More invoices in scope. Same tone-matching, same approval gates." (Accounts receivable, or AR, is the money customers owe a business.) Under the heading "What doesn't change", the file tells Claude: "Nothing sends without explicit approval, one batch at a time."

For Devon, that means no batch of reminders goes out until he explicitly approves it. Approval is given batch by batch, so a later batch needs its own yes from him.